**Worked example: one afternoon on a Claude Max plan**

Priya subscribes to Claude Max and has enabled usage credits, the pay-as-you-go balance billed at standard API rates once included limits are fully used. Her afternoon shows how different features draw on the plan.

*Coding.* She spends the first stretch in Claude Code in her terminal. That work has no allowance of its own: terminal usage and Claude conversations are combined when counting toward her limits, and usage credits apply to both.

*Research.* Next she uses Research mode in Claude to compare three charting libraries. A Research session may go through tokens faster, since it performs multiple searches and a comprehensive analysis. Partway through, her five-hour session limit is fully used. Having exceeded the included limit, the remaining Research work is covered by usage credits.

*Project chat.* She then asks questions in a project that holds her design specification. Because the conversation uses that document, it counts toward the context. Usage credits are charged on all tokens processed, so the specification's content is part of the cost along with her own messages.

*Model choice.* Priya had been working with an Opus model. For the routine follow-up questions she switches to the most recent Sonnet model. The most efficient Haiku model would also have been a fit, as either is recommended for most tasks and offers excellent performance at lower token costs than Opus models.